**Our brand team is nervous about AI-written copy. I heard Anthropic's retail guide suggests starting on minor categories and keeping an approval step. Is that right?**

Yes, both are in it. Anthropic's Enterprise AI Transformation Guide for Retail says a content generation pilot builds operational confidence for three reasons. All content requires approval before going live, quality can be A/B tested against human baselines (compared directly with human-written versions), and teams can start with low-stakes categories before touching hero products or brand campaigns.

On value, the guide claims that content teams produce descriptions faster while keeping a consistent brand voice across thousands of SKUs. It says creative staff shift from repetitive catalog work to strategic campaigns, and that time-to-market for new product launches accelerates.